**Why a new helper does not start at 0s**

A helper agent spawned three minutes into a task sees `[elapsed 182s]` on its first turn, because elapsed time belongs to the whole team and not to one agent. This holds in the clock-enabled arms (latency pressure or latency budget) of the Claude Cookbook's Python notebook "Multi-agent teams under latency pressure and budgets", published September 18, 2026. `run_team` builds one `TeamClock` and one flag for the run:

```python
hub, clock = Hub(), TeamClock(budget)
show_clock = latency_pressure or budget is not None
```

The lead receives both values, and the `create_subagents` handler passes the same two to `run_agent` for every helper it starts.